An electric scooter maker's product team wants profiles of competing brands. The developer's first prompt to Claude mixes research notes, a sample profile and the request into one block, so even a human reader confuses the sample with real data.

Anthropic's market-intelligence prompt, which illustrates constraining with examples (showing Claude a sample of the wanted output), keeps these parts apart. Competitor data sits in a `<data>` tag holding a `{{DATA}}` placeholder. The sample follows its own introductory line, and the request comes last. Shortened to two fields, it reads:

```text
Here is our competitor data:
<data>
{{DATA}}
</data>

Output following this example format:

<competitor>
  <name>Rival Inc</name>
  <overview>A 50-word summary.</overview>
</competitor>

Now, analyze AcmeGiant and AcmeDataCo using this format.
```

The developer substitutes the research notes for `{{DATA}}` and names the scooter brands in the closing line.